**Q: I'd like to track who came and went during a Zoom call. How does the Zoom plugin's webhook sample log arrivals and departures?**

Two handlers do this in the Zoom plugin's "Meeting Details with Event Subscription" example (anthropics/knowledge-work-plugins), and both read the person from `payload.object.participant`. On `meeting.participant_joined`, the code appends a record with `user_id`, `user_name`, `email` and `join_time`, marked `in_meeting`. On `meeting.participant_left`, it looks up the stored record by `user_id` and, if one is found, fills in `leave_time` and changes the status to `left`.

```javascript
// meeting.participant_joined
state.participants.push({
  user_id: participant.user_id,
  user_name: participant.user_name,
  email: participant.email,
  join_time: participant.join_time,
  status: 'in_meeting'
});

// meeting.participant_left
const p = state.participants.find(p => p.user_id === participant.user_id);
if (p) {
  p.leave_time = participant.leave_time;
  p.status = 'left';
}
```